Tribe AI sells outcomes rather than AI, in the words of its CTO, Pooja Brown: "We're not here to sell AI. We're here to sell outcomes." Speaking in Anthropic's case study, she said many companies take little pieces of their work and automate them with Claude. Tribe's aim, she said, is to change a customer's entire development lifecycle, from the minute a meeting finishes to shipping that meeting's outcome to production.